When a listener taps the microphone in a music-discovery app, that one answer is read aloud and should contain no lists. The developer adds the instruction, gets the reply, then strips it out of the history.

Removing a sent system message invalidates the prompt cache from there on, and on models with preserved thinking it invalidates later thinking blocks and can cause a 400 error. Single-turn guidance should be a turn-scoped system message from the start, a Messages API beta. In Python:

```python
client = anthropic.Anthropic()

response = client.beta.messages.create(
    model="claude-opus-5-6",
    max_tokens=4096,
    messages=[
        {"role": "user", "content": "Suggest something like this album."},
        {
            "role": "system",
            "clear_at": "next_user_message",
            "content": "This reply is spoken aloud: use no lists.",
        },
    ],
    betas=["mid-conversation-system-clear-at-2026-08-21"],
)
```

Leave it in `messages` unchanged afterward. Once the listener's next message follows Claude's reply, it renders nothing and costs no input tokens.